**Q: I wrote a Claude Code plugin and it feels helpful, but I have no evidence. Is there a built-in way to measure whether it actually improves results?**

Use `claude plugin eval` from your shell. It runs the plugin's eval cases and reports scored results. The command requires Claude Code v2.1.269 or later.

```bash
claude plugin eval [target] [options]
```

Claude Code runs every case several times, in an isolated session with the target plugin loaded. By default it also runs the case without the plugin, so the report shows the difference that the plugin makes. If you leave out `target`, the command uses the current directory. If the plugin has no cases yet, `claude plugin eval init` creates an eval suite for it.